A wine-pairing service lets diners paste links to restaurant menus, and its developer wants a ceiling on how many pages Claude opens while answering one message. A counter in the app's code cannot help, since the API does the retrieving in the middle of the request.

The web fetch tool on the Messages API has a parameter for this: `max_uses` limits the number of fetches in a turn. It is also one of the controls to consider when data exfiltration is a concern, because fewer outbound requests are possible.

The cap has an exception. With Resumable Messages, a beta feature, a turn that is resumed with a resumption token can exceed `max_uses`. If the service resumes turns that way, the total may go past the configured number. In Managed Agents, web fetch comes without `max_uses` altogether.